When a developer wants an agent to start running code without first installing languages, databases, or command-line utilities, the Claude Managed Agents option that fits is a `cloud` environment. Its sandboxes are Linux containers, isolated and hosted by Anthropic, with that software in place from the start. Teams that run sandboxes on their own machines use self-hosted sandboxes, where the cloud specifications do not apply and the available software depends on their worker. Managed Agents is in beta.